**Where the SDK tool runner is available**

The tool runner is a helper in Anthropic's SDKs that handles the agentic loop, error wrapping and type safety for tool use with Claude. It runs tools when Claude calls them, handles the request/response cycle and manages conversation state. Its status is the same for every model: beta. No model offers the tool runner outside beta.

Platforms differ in which APIs the tool runner supports, and they fall into two groups.

The first group is the Claude API and Claude Platform on AWS. Both support the tool runner with two APIs, the Messages API and Managed Agents. Support is in beta for each API and covers all models.

The second group has Messages API support only in its listing. It includes Amazon Bedrock and Amazon Bedrock (bedrock-runtime), Claude Models on Google Cloud in both the Anthropic managed and Google managed forms, and Microsoft Foundry. On each of these, the tool runner works with the Messages API in beta for all models, and Managed Agents support is not listed.

| Platform | Messages API | Managed Agents |
| --- | --- | --- |
| Claude API | Beta | Beta |
| Claude Platform on AWS | Beta | Beta |
| Amazon Bedrock | Beta | Not listed |
| Amazon Bedrock (bedrock-runtime) | Beta | Not listed |
| Claude Models on Google Cloud (Anthropic managed) | Beta | Not listed |
| Claude Models on Google Cloud (Google managed) | Beta | Not listed |
| Microsoft Foundry | Beta | Not listed |

Every "Beta" cell in the table applies to all models, so the platform decides which APIs are supported and the model choice does not.